Seeing `"email_hash": null` and `"name_hash": null` after creating a Claude API user profile means that the platform never sent those two hashes. Omitted details come back as keys with null values instead of disappearing, so client code should test for `null` to learn whether a detail was supplied. This holds for every field of `external_user_details` in the response of the beta `POST /v1/user_profiles` endpoint. The legacy beta headers `user-profiles-2026-03-24` and `user-profiles-2026-08-18` are the exception, since they omit the whole object.